**Can I check our EFS bucket's status from a Python script instead of opening the Console?**

Yes, through the Admin API. In Enterprise Frontier Safeguards (EFS, in beta), Anthropic's record of your customer-owned bucket is called an External Storage. Retrieve it by ID with the Python SDK and read `status.type`:

```python
client = anthropic.Anthropic()

storage = client.beta.organization.external_storage.retrieve(
    "estrg_01SDCCSbTxrXDpWc1phhtcfK"
)

print(f"status: {storage.status.type}")
```

Swap in your own External Storage ID. The printed value is `pending_configuration`, `available`, `active`, or `draining`, and each one matches a status that the Claude Console shows under **Storage destinations**.